**Linkly as a Claude connector**

Linkly is a link-management and analytics platform. It appears in the Claude marketplace as a connector, meaning an integration that gives Claude a set of named tools for working with an outside service. The marketplace listing sums up its purpose in one sentence: "Create and manage short links, track click analytics, and automate URL management."

According to the listing, connecting Linkly to Claude opens up five kinds of work. A user can create branded short links, look up and search existing links, read click analytics, manage custom domains, and configure click webhooks. One condition applies to all five: the work takes place within the user's authenticated Linkly workspace.

Click analytics come in three forms. The first is time-series data, which shows clicks over time. The second is a breakdown of clicks, and the listing names three dimensions for it: country, device and referrer. The third is raw exports. A user who wants a trend, a user who wants to know where clicks came from, and a user who wants the raw click data are each served by one of these forms.

Access to the workspace is established by signing in with Linkly via OAuth, an authorization method in which the user logs in to the service to grant access. The listing states that there are no API keys to copy or paste, so setting up the connector involves a sign-in and no manual handling of a key.